Marisol, a freelance illustrator on the Claude Pro plan, keeps her client mail in an old Hotmail inbox. She linked that inbox to Claude, then asked it to build a rule for sorting newsletters, and Claude had no tool to do it.

She is using Claude's Microsoft 365 connector with a personal Microsoft account (such as Outlook.com, Hotmail, Live, or MSN), an option offered on Free, Pro, Max, and Ultra plans and not shown on Team and Enterprise. Personal accounts receive the connector's tools with these exceptions:

- the Teams tools
- `chat_message_search`
- `find_meeting_availability`
- `outlook_find_available_time`
- `outlook_create_filter`
- `outlook_delete_filter`
- `outlook_set_vacation`

Because `outlook_create_filter` is on that list, Claude can't create the rule for her Hotmail account. The connector's remaining tools are still hers to use.